**How to enable IP allowlisting for Claude Enterprise**

IP allowlisting, available for Claude Enterprise plans only, is enabled through Anthropic. The organization first compiles a list of all necessary CIDR ranges, meaning blocks of IP addresses written like `10.0.0.0/8`. It then shares that list with its Anthropic Contact or the Anthropic Support team, who can add the ranges to the account's allowlist to enable the feature. Omitting required ranges could lock users out of Claude.